# Lecture notes: how wide is each prefix's coverage on Amazon Bedrock?

Claude requests to the `bedrock-runtime` endpoint of Amazon Bedrock name an inference profile, whose ID starts with a prefix: `global`, `us`, `eu`, `jp` or `au`. AWS uses that prefix to decide where the request goes through cross-region inference (CRIS), and the choice also affects pricing. The five prefixes cover different shares of the 20 Claude models in Anthropic's table. From widest to narrowest:

1. **`us`: all 20 models.** No model in the table lacks it.
2. **`global`: 19 models.** The one gap is the deprecated Claude Opus 4.1 (`anthropic.claude-opus-4-1-20250805-v1:0`), which is listed with `us` alone.
3. **`eu`: 14 models.** The six without it are Claude Opus 5.6, Claude Sonnet 5.6, Claude Fable 5.1, Claude Fable 5, Claude Mythos 5.1 and Claude Opus 4.1. Claude Fable 5.2, Mythos 5.2, Opus 5.5, Sonnet 5.5 and the deprecated Opus 4.5 are among those that have it.
4. **`au`: 11 models.** These are the eight `jp` models below, plus Claude Opus 5, Claude Opus 4.6 and Claude Sonnet 5.
5. **`jp`: 8 models.** They are Claude Opus 5.5, Opus 4.8, Opus 4.7, Sonnet 5.5, Sonnet 4.6, the deprecated Sonnet 4.5, Haiku 5.5 and Haiku 4.5.

Two observations follow from the list. Any model that takes `jp` takes all five prefixes. A higher version number doesn't imply wider coverage either: Claude Opus 5.6 is listed with `global` and `us` only, whereas Claude Opus 5.5 is listed with every prefix.

The counts reflect Anthropic's table. AWS adds prefixes over time, so its model cards can differ.